A linked cloud account on Claude Platform lets an organization's approved Anthropic programs apply in a cloud account that it administers, but the link can't make a program work on a platform that doesn't offer it. For the Cyber Verification Program, one of the programs that give approved organizations more access, the Claude Help Center lists the platforms that offer it.